Process isolation is the highest-leverage single mitigation for a Model Context Protocol (MCP) server that runs locally on your laptop or workstation. A local MCP server is an ordinary child process of your user account, so by default it can read what you can read. Isolating that process turns "this server can read my SSH keys" into "this server can read an empty directory". The protection also holds when provenance checks, such as identifying the publisher and verifying the package name, have failed to catch a bad server.